The Productboard connector for Claude, listed in the Claude marketplace, has four tools for comments and mentions and three for organizing items, all within its `documents_` group. The comment and mention tools are:

```
documents_create_comment
documents_get_comments
documents_reply_to_comment
documents_resolve_mention
```

The tools for organizing items in Productboard, the product management platform that the connector opens to Claude, are:

```
documents_create_folder
documents_move_item
documents_rename_item
```